Choosing which Claude model and effort level to use for a commerce agent starts with setting targets: quality metrics such as task completion, answer relevance and grounded accuracy, a minimum acceptable eval score, and budgets for p50 and p99 latency and for cost. The next step is a sweep, in which the whole eval suite runs on each candidate model and effort level. Teams with production traffic weight the outcome by their actual query mix. Anthropic's guide to the anatomy of effective commerce agents recommends this procedure, regarding model size and effort as one tradeoff of intelligence against latency and cost.